**Listing Cowork sessions that run in the cloud**

Cowork sessions that run in Anthropic-managed cloud environments are called remote sessions in the Claude Compliance API. A caller who wants a list of them gets results spanning the organizations that its key may read. The request is a GET with no path parameters, and the endpoint goes by the name "List remote sessions":

```
GET /v1/compliance/apps/sessions/remote
```